**Q: Sandboxed commands in Claude Code keep asking me about the same domains, which gets old. I'd like to approve them ahead of time, maybe with a wildcard, but there's one domain under that wildcard I still want blocked. Can I have both?**

You can. The `sandbox.network` setting governs which hosts, ports, and sockets sandboxed commands reach, and two of its keys work together here. Add the domains you trust to `sandbox.network.allowedDomains`, which pre-allows them so that sandboxed commands stop prompting. Then list the unwanted one in `sandbox.network.deniedDomains`, which blocks a domain even when it falls inside an allowed wildcard.

Both keys are accepted in every settings file: user (`~/.claude/settings.json`), project (`.claude/settings.json`), local (`.claude/settings.local.json`), and managed.